The Message Batches API, which processes many Messages requests asynchronously, works best with a few habits. Check the batch's processing status regularly and add retry logic for requests that fail. Consider dividing a very large dataset across several batches so that it is easier to manage. Before submitting, dry run one request shape through the Messages API to avoid validation errors.